**We moved our plugin marketplace to a new repository, but Claude Code rejects the add because settings still list the old source. How do I switch over?**

Change the declaration first. Claude Code refuses to add a marketplace whose name has an `extraKnownMarketplaces` entry in user or managed settings listing a different source, and reports `Cannot add marketplace "<name>": its source doesn't match its extraKnownMarketplaces entry in user or managed settings`.

To use the new source, edit or remove that `extraKnownMarketplaces` entry, then add the marketplace again with `/plugin marketplace add` in a session. The exception is an entry declared by managed settings. In that case, ask your administrator.